**From a classroom pilot to launch for a language-tutoring app**

Three Spanish teachers have agreed to try a mobile language-tutoring app before it launches. Its solo developer uses Linked billing in Claude Platform OAuth and wonders how to let those teachers in first, how to release the app afterward, and what to do if the app needs edits or the project is dropped.

For Linked billing, Claude Platform lets a developer add test users to an app, publish the app, and change or delete it. Here, the three teachers become test users, the launch means publishing, and later edits or a shutdown mean changing or deleting the app. The steps are in the guide "Test and publish your app": https://platform.claude.com/docs/en/manage-claude/oauth-apps/linked-billing/test-and-publish.

Before setting a launch date, the developer should remember that Claude Platform OAuth is prerelease software, a Beta Service. It might not suit production use, and endpoints, parameters, and behavior can change during the beta.